Keeping every data answer and every data build on the same definitions is the job of a semantic layer, which encodes the definitions and metrics a company has agreed on. Anthropic's Claude Tag guide for startups calls such a layer the key to one company's self-serve analytics, where a question asked in Slack can end as a dashboard merged to production, whoever asks it. The setup covers conversational analytics as well as full data builds, and it runs on Claude Tag at the EDI platform Orderful.